Open-source maintainers already receive large volumes of low-quality automated vulnerability reports, and many have started ignoring anything that looks AI-generated, according to Anthropic. To avoid adding volume without signal, a person should check each finding and be prepared to attach their own name before sending it to a project, dependency or vendor. This human-verification condition comes from Anthropic's article "Preparing your security program for AI-accelerated offense."